**Q: Am I right that in Command by Asana the agents gather tickets but humans still choose what goes into an engineering cycle?**

That is how Anthropic's September 29, 2026 article on Asana describes it. In Command, Asana's product for managing large engineering teams, agents populate a team's unplanned board with tickets pulled from customer feedback and from comments in the team's feedback channel in Slack. People decide what moves from that board into the cycle. Command then predicts the cycle's time to completion with three estimates: optimistic, balanced and conservative. A ticket can be assigned either to a person or to a coding agent.